**We're building our own multi-agent harness. What are my options for keeping Claude Opus 5's delegation under control?**

You have two. The first is prompt guidance: state explicitly which scenarios warrant handing work to a subagent, meaning a separate agent that the model launches for part of a task. The second is a deterministic cap on how many agents can be launched.

Some control is needed because Claude Opus 5 delegates to subagents more readily than prior models did. Delegation pays off for sizeable tracks of work that are genuinely independent of each other. Applied to small tasks, it multiplies both cost and time. If your harness supports subagents, put guidance in the prompt or set a cap before running Claude Opus 5 in it.